**Finding MCP authorization meeting notes and topic discussions**

To read what was said at a Model Context Protocol (MCP) authorization call, look for that call's agenda thread, which keeps both agenda and notes; the modelcontextprotocol GitHub Discussions page carries a cross-posted link to it. To follow a single subject, such as a particular draft, a numbered SEP proposal or a pairing of deployments, look for its dedicated thread rather than a dedicated channel, since none are created per topic. Every one of these threads sits inside one Discord channel, `#auth-ig`, run by the MCP Authorization Interest Group.